The integration-management skill in the corporate-legal plugin of Anthropic's claude-for-legal repository closes its standard workplan with four Day 180 items that legal owns. An entity merger filing applies if the rationalization decision is to merge, and an entity dissolution filing applies if the decision is to wind down. Both are high priority, as is full novation of contracts requiring the acquiror's name. Rep survival tracking, which notes the upcoming expiry date, is medium priority.